**Q: The examples in the small-business plugin's style guide show USD, so I assume reports default to US dollars. Is that right?**

That assumption is mistaken. In Anthropic's small-business plugin, the artifact style guide says the `USD` figures in its examples illustrate the shape of an amount and are not a default. Amounts follow the owner's currency: every figure a page shows carries the business's ISO currency code, written like `GBP 1,240` or `AUD 18,400`. Skills read the code from the `## Business context` block, the stored profile of the business, following the rules in `shared/currency-and-locale.md`. A business whose stored currency is pounds sterling therefore sees `GBP` beside each amount on its pages.